**When Claude Tag opens a ticket in our tracker from a Slack channel, will it show up as done by whoever asked?**

No. In Slack channels, Claude Tag acts under its own service accounts rather than as the person who made the request. Your connected systems see the agent's own accounts, so any action Claude takes in a connected tool is attributable to those service accounts. If a teammate asks Claude in a channel to file an issue through a connector, the issue tracker sees Claude's service account as the actor. One-to-one DMs from members who have connected a Claude account work differently: they run on that member's own claude.ai account.